Every time Hana asks Claude to draft an update in her museum's exhibitions channel, she pastes in the same paragraph about how her team likes things written. She keeps that paragraph in a note on her desktop, and she would like Claude's work to fit the team better without relying on that note alone.

In Claude Tag, Claude's work can be refined through memory and instructions. These are one way for a team to shape how Claude works in its channels. Claude Academy teaches the topic in the course "Introduction to Claude Tag", in the lesson "Refine Claude's work through memory and instructions". Hana will find it as the first lesson of the part named "Shape how Claude works in your channels". The same part goes on to two other lessons, one on letting Claude reply without being tagged and one on scheduling recurring work.